A freelance developer, Tomás, wants to hand a directory path to the Claude sessions he runs in VS Code's chat panel. He entered `~/claude-client` as the value for `CLAUDE_CONFIG_DIR`, and the path wasn't resolved to his home folder.

He was in the right place: the Claude Code VS Code extension's `claudeCode.environmentVariables` setting defines environment variables for chat panel sessions. It defaults to `[]` and takes a list of objects, each with a `name` field and a `value` field. The trouble is the path. When `CLAUDE_CONFIG_DIR` is set here, it must be absolute, because the extension doesn't expand `~` and ignores a relative value. Tomás writes the path out in full:

```json
"claudeCode.environmentVariables": [
  { "name": "CLAUDE_CONFIG_DIR", "value": "/home/tomas/claude-client" }
]
```